A hospital scheduling coordinator wants to move a team onto longer shifts over fewer days and asks the employment lawyer whether extra pay will be owed. Checking the federal rule alone seems like enough to her.

According to the wage-hour-qa skill in Anthropic's employment-legal plugin (anthropics/claude-for-legal), it is not, because some states have daily overtime and double-time rules that federal law does not. Daily and weekly overtime rules are on the skill's list of items Claude should verify as current.

When asked "Do we have to pay overtime for X?", Claude is told to research federal overtime under the FLSA plus any state-specific overtime rules, including daily OT, double-time and alternative workweeks. The skill treats the answer as jurisdiction-specific and time-sensitive, so it routes the question to research instead of stating a rule itself.